Run history shows nothing when a Claude Managed Agents (beta) scheduled deployment shuts down because its agent is gone. Two paths lead there, and neither writes a deployment run. If the agent was deleted, the deployment is archived at its next cron trigger, when the missing agent is detected. If the agent was archived, there is no wait, because that one operation archives agent and deployment together.